Two background jobs at a real-estate listings company broke ten days apart in April 2026, though nobody had deployed anything. The job that writes short photo captions failed on every call. The job that compares large bundles of neighborhood reports failed only on its biggest inputs.

Each failure matched a Claude API retirement. The caption job named Claude Haiku 3 (`claude-3-haiku-20240307`), which Anthropic retired on April 20, 2026, and from then on all requests to it returned an error. The recommended upgrade was Claude Haiku 4.5.

The comparison job ran on Claude Sonnet 4.5 with the 1M token context window beta. That beta was retired on April 30, 2026 for Claude Sonnet 4.5 and Claude Sonnet 4, so requests above the standard 200k-token window returned an error. Moving to Claude Sonnet 4.6 or Claude Opus 4.6 restored the 1M window.